**Choosing where a security rule belongs in Claude Code**

Who should a security rule reach? A rule for all projects on one machine goes in the user scope, `~/.claude/claude-security-guidance.md`. Rules that a whole team shares are committed with the repository in `.claude/claude-security-guidance.md`. Personal overrides belong in `.claude/claude-security-guidance.local.md`, which should be listed in `.gitignore`. These are the three places where Claude Code's security-guidance plugin finds guidance for its vulnerability reviews, and it uses the same three for `security-patterns.yaml`, its per-edit match rules. The way the plugin was enabled has no effect on this lookup.